The founder of a piano-tuning appointment service wants to start connecting an internal MCP server on Monday. A friend whose employer runs a similar connection under Claude Enterprise has offered to share his notes on credentials.

Two things shape her plan. First, MCP tunnels on Claude Platform are in research preview, so access has to be requested before trying them. The form is at https://claude.com/form/mcp-tunnels.

Second, the friend's notes describe a different arrangement. A tunnel in Claude Enterprise has its own tunnel credentials. On Claude Platform, the Tunnels REST API at `/v1/tunnels` takes a Workload Identity Federation (WIF) access token with the `workspace:manage_tunnels` scope, plus the headers `anthropic-version: 2026-10-21` and `anthropic-beta: mcp-tunnels-2026-06-22`. That token and those headers are for Claude Platform, so her scripts would be no template for his Enterprise tunnel either.